**Q: Tools are enabled and credentials are in place for my Claude Managed Agent. What else should I verify before the test session?**

Walk through the job description clause by clause and confirm three more things.

- **Reachability.** Every external host the job touches must be reachable under the environment's networking choice. With `limited`, that comes from `allowed_hosts`, `allow_mcp_servers: true` or `allow_package_managers: true`, depending on the host.
- **Mounts.** Every file, repo or dataset the job references has to be mounted. If the task says "compare against last quarter's spreadsheet," upload that file through the Files API and mount it (file mounts are read-only).
- **A checkable finish.** You need a way to tell that the job is done. For a single deliverable, that's a rubric with gradeable criteria.

Fix anything missing before you run.